Anthropic's guide "Zero Trust for AI agents," published May 27, 2026, covers the security considerations that are unique to agentic systems. Those it names include tool access, autonomous decision-making, context persistence, and multi-agent coordination. The topic forms one part of the guide's practical framework for deploying autonomous AI agents in the enterprise.